A firmware developer at a smart-thermostat maker on the Claude Platform has a Console Admin API key saved in the environment variable `ANTHROPIC_ADMIN_KEY`. He wants to look at raw daily coding metrics in a terminal before deciding how to chart them.

One cURL call to the Claude Code Analytics API does it:

```bash
curl "https://api.anthropic.com/v1/organizations/usage_report/claude_code?starting_at=2025-09-08" \
  -H "anthropic-version: 2026-10-21" \
  -H "x-api-key: $ANTHROPIC_ADMIN_KEY"
```

The path is `/v1/organizations/usage_report/claude_code`, and the `starting_at` query parameter holds a date, here `2025-09-08`. The `x-api-key` header carries the Console Admin API key, which an organization admin creates in the Claude Console, and `anthropic-version` names the API version. The API reports daily Claude Code metrics for each user, including sessions, lines of code, commits, pull requests, tool acceptance, and estimated cost by model. His organization needs access to the Admin API to use it.